**Compaction hurts session-scoped MCP state too**

If a compactor discards live tool-call results while condensing a conversation, the model loses more than a cart's ID: it also loses track of the items in a cart held in session state. Compaction is thus a problem for long-horizon state of any kind. Outside that harder case, opaque values like commit hashes, PR numbers, URLs, file paths and UUIDs already travel through conversations routinely. This is the defense of explicit state handles in SEP-2567, the Model Context Protocol proposal created 2026-03-11, stated about models generally.